**Unblocking merges while leaving the approval check running**

To let merges through without shutting down Claude Approvals, the pull request check on GitHub, make the changes in order. Begin by dropping the check as a requirement on non-default branches. Next, switch each of the repository's policy files to observe mode, in which the check shows what the policy would decide:

```yaml
mode: observe
```

Where an organization policy exists, go to its config repository and put `"!org:<repository>/**"` in each organization rule's `paths`. After that the check normally no longer blocks. This does not end charges, because classifiers keep running and billing.